Noor works from a shared coworking space and maintains an MCP server that lets Claude check a bakery's orders. The code is already set up for hosting. She wants to run it on her laptop to try a fix, without letting the people at nearby desks reach it.

In the MCP Python SDK, the `host="0.0.0.0"` argument to `mcp.run()` opens the server to requests from the network. Without it, only programs on the same computer can reach the server, so Noor leaves it out locally. She also adds `"localhost:*"` to `allowed_hosts`, because the SDK refuses requests sent to names that aren't listed:

```python
from mcp.server.transport_security import TransportSecuritySettings

security = TransportSecuritySettings(
    allowed_hosts=["orders.example.com", "orders.example.com:*", "localhost:*"],
)

if __name__ == "__main__":
    mcp.run(
        transport="streamable-http",
        transport_security=security,
    )
```

The hosted copy still needs `host="0.0.0.0"`.